**Two of my Claude Code sessions message each other at length on purpose. How do I let long back-and-forths through, including in a cloud environment?**

Claude Code 2.1.361 (January 6, 2027) added two controls for this. The first is the `crossSessionLoopGuard` setting, which also has an option in `/config`. It lets three kinds of traffic between your sessions through: long exchanges, bursts of messages and repeated messages.

The second is `CLAUDE_CODE_CROSS_SESSION_LOOP_GUARD`, added in the same version to change the limit on long exchanges between sessions in a cloud environment. Keep the scopes apart when you choose: `crossSessionLoopGuard` covers long exchanges, bursts and repeats between your sessions, while `CLAUDE_CODE_CROSS_SESSION_LOOP_GUARD` is the one for adjusting the long-exchange limit in the cloud.